A sales rep who wants one thorough briefing on all external calls coming up over the next 7 days has a dedicated skill for that job. It is called weekly-prep-brief, and it ships inside the Common Room plugin, which links Claude to Common Room's MCP server. That plugin is partner-built and is published in Anthropic's GitHub repository anthropics/knowledge-work-plugins.